Writing a dashboard script, a data analyst wants to list the externally hosted plugins that a pull request touched and mark which ones are strict. Some marketplace entries never mention strictness at all, and he is unsure how to label them.

The `validate-plugins` GitHub action in `anthropics/claude-plugins-community` answers this in its `changed-external` output, a JSON array in which each object has the shape `{name, source, strict}`. The `strict` field is `false` only when it was explicitly set that way. An absent or null value is treated as strict, so the analyst labels an entry non-strict only on an explicit `false`.

The distinction matters in step 30, the action's external validation step. A `strict:false` (skills-only) entry with no `plugin.json` gets a synthesized minimal manifest there instead of failing for a missing manifest.